A data engineer at a news organization wants to save Claude's answer to a file as a plain string. When she prints `response.content`, she sees a sequence of objects where she expected a paragraph, and she has been picking pieces out by hand.

A Claude API response carries its output as content blocks, each with a `type`. The Claude Cookbook recipe "Using Haiku as a sub-agent" (March 13, 2024) turns them into one string in Python by keeping the blocks whose type is `"text"` and joining them:

```python
response = client.messages.create(model="claude-haiku-5-5", max_tokens=2048, messages=messages)
text = "".join(block.text for block in response.content if block.type == "text")
```

The condition skips any block that is not text, and the empty separator concatenates the rest in order. The recipe uses this expression both for the prompt written by Claude Opus 5.5 and for the extractions returned by Claude Haiku 5.5.